**Briefing: Wolfram in the Claude Marketplace**

Wolfram has a listing in the Claude Marketplace (claude.com/marketplace), at claude.com/marketplace/plugins/wolfram. Its tagline reads "Inject precise, real-time computation and knowledge". The product on offer is the Wolfram MCP Server, and the listing carries an "Add to Claude" link for adding it to Claude.

**What it integrates.** The server brings together two things that carry the Wolfram name: Wolfram Language and Wolfram|Alpha. Through that integration, an AI environment gains access to curated data and to sophisticated algorithms. The listing's own summary is that the server "transforms your AI environment into a rigorous computational powerhouse", a phrase that belongs to the listing as its description of the product.

**What tools it provides.** Three tools are listed for the Wolfram MCP Server:

- `WolframContext`
- `WolframLanguageEvaluator`
- `WolframAlpha`

Two of those names echo the products that the server integrates. `WolframLanguageEvaluator` contains the name of Wolfram Language, and `WolframAlpha` matches Wolfram|Alpha. The spelling differs in the second case: the product is written with a vertical bar between the two words, while the tool name runs them together with no bar and no space.

**Key points.** The listing is named Wolfram, the product is the Wolfram MCP Server, the integrated products number two, and the tools number three.